**How do I give one team an extra plugin marketplace in Claude Desktop 3P while keeping the company ones?**

Use the team's permission policy in the Enterprise Admin Console. In the policy, click **Edit** next to **Plugin marketplaces** and add the team's marketplace. A policy's marketplaces can come in addition to the organization-wide list or instead of it, and the **Also include the organization’s marketplaces** checkbox decides which.

Leave it selected for your case. The group then gets the marketplaces in the policy plus those in the organization-wide list, including any that you add organization-wide later. A new list in a policy starts empty with the checkbox already selected.